**Q: New clause type, nothing in our playbook about it. What does escalation-flagger do?**

It asks instead of guessing. The escalation-flagger skill, part of the commercial-legal plugin in Anthropic's claude-for-legal repository, instructs Claude not to guess the threshold for a contract term that the playbook doesn't address. Claude is told to ask the reviewing attorney whether this class of issue should escalate. It is also told to offer to record the attorney's answer in the practice profile, `~/.claude/plugins/config/claude-for-legal/commercial-legal/CLAUDE.md`, so that future reviews handle that kind of term consistently.